Claude's individual plans (Pro, Max and Ultra) have no standard discounted pricing, and there are no standing discounts available on request. Anthropic's Support team cannot issue one-off discounts or coupons. Anthropic does occasionally run limited-time promotions, which are typically announced through its official channels. Following its official social media accounts or signing up for its newsletter is the recommended way to hear about them.